**Worked example: reviewing a new job that runs the Claude Code action**

Suppose a contributor to anthropics/claude-agent-sdk-python adds a GitHub Actions job with a step that has `uses: anthropics/claude-code-action`. The repository's CLAUDE.md says jobs that call Claude keep three protections, namely an egress-firewall runner, a network allow list and auto permission mode. A reviewer confirms the first two and then finds four problems in the draft.

*The step omits the permission mode.* Its `claude_args` must include this flag, and the same would hold for a local action with a `claude_args` input:

```
--permission-mode auto
```

With the flag set, a tool call that needs permission and falls outside the allowed tools runs only if Claude Code's safety review passes it. The reviewer also asks that the step allow only the tools the job needs. Had the step carried a `--disallowedTools` list, that list would stay.

*The step uses a model older than `claude-opus-4-6`.* On such a model Claude Code falls back to its default permission mode, so the step needs `claude-opus-4-6` or newer.

*The job is placed in the `production` environment.* PyPI grants upload rights through trusted publishing only to jobs in that environment, so a job that calls Claude stays out of it. The PyPI upload rights and the deploy key belong to the `publish` and `release` jobs of `build-and-publish.yml`, which do not call Claude.

*A debugging step prints environment variables.* CLAUDE.md forbids printing tokens or environment variables in workflow logs, so the step is removed. The reviewer finishes by confirming that the `permissions:` block is minimal.